# Two inheritance rules: combined lists and fallback values

A multiagent session in Claude Managed Agents has a coordinator and a roster of agents that can be called to work in separate threads. The settings of the `web_search` and `web_fetch` tools pass down the chain of calls by two different rules.

## Rule one: domain lists combine

Every list on the path to a thread is in force at once: the roster agent's own, those of each agent that called it, and the coordinator's current lists. The `allowed_domains` lists are intersected and the `blocked_domains` lists are unioned. Both operations can only shrink what is reachable, so a roster agent may narrow web access and can never widen it.

When the allow-lists have nothing in common, the tool is not removed. It remains available, each call fails with `url_not_allowed`, and the tool description informs the model of this. Keeping a roster allow-list inside the coordinator's avoids that state.

## Rule two: single values fall back

`max_content_tokens` (the `web_fetch` cap on fetched text entering context) and `user_location` (the approximate location for `web_search`) are never merged. A thread takes the first value found in this order:

1. The agent's own value.
2. Its caller's value.
3. The coordinator's value.

A roster agent with `max_content_tokens` of 50000 therefore uses 50000 even when the coordinator sets 20000. The "narrow only" property belongs to domain lists alone.

## Two special participants

A roster entry written as `{"type": "self"}` follows the coordinator's web tool settings. The outcome grader, which assesses a session's outcome, runs with neither `web_search` nor `web_fetch`.